Server-side compaction and context editing are Claude Platform features whose conversation shapes the preserved-thinking check honours. On models such as Claude Fable 5.2 and Claude Haiku 5.5, that check verifies that the system prompt, tools and messages before a `thinking` block match what originally produced the block. It compares the conversation as the client sent it, so the API's own threshold compaction and context editing never count as edits. On-demand compaction is one of the honoured shapes as well, and it is in beta as `compact-2026-09-04`.